**Q: What's the minimum Go SDK version for Claude Opus 4.5? And is Effort in that one too, or later?**

Both are in version 1.19.0 of the Anthropic Go SDK (anthropic-sdk-go), released on 2025-11-24. That release added support for five things together:

- Claude Opus 4.5
- Effort
- advanced tool use features
- autocompaction
- Computer Use v5

You don't need separate upgrades for these. The release before it, 1.18.0 (2025-11-14), predates all five, so a Go project on 1.18.0 or earlier should move to 1.19.0 or later to get SDK support for Claude Opus 4.5 and Effort.